A ski resort publishes a snow-conditions bulletin that Claude drafts at dawn with nobody watching. Seasonal developers come and go, and each winter someone swaps in a newcomer's credential to keep the bulletin alive.

A service account key ends that routine. This type of Developer API key acts as a service account rather than as a person. It works in one workspace, or in the workspaces where the service account's role allows API use.

To get one, an organization admin creates a key in the Claude Console and chooses the service account under **Linked account**. No other role can create this type.

The key is tied to the service account's life: it stops working when the service account is archived. If the admin scopes it to one workspace, it also stops when that workspace is archived or the service account loses access to it.